**Setting Up Inference Hooks for Claude: An Administrator's Checklist**

Inference hooks let an organization's own AI security server rule on governed prompts before Claude receives them. The points below cover what an administrator should confirm and expect, based on Anthropic's August 5, 2026 beta announcement.

1. **Confirm the account type.** The feature is in beta, and the beta is for Enterprise organizations.

2. **Confirm the role.** Setup needs someone who holds the Owner or Primary Owner role.

3. **Point Claude at the security server.** Once Claude is directed to the organization's AI security server, every governed prompt is held for that server's verdict, meaning its answer of allow or deny. The policies applied are the ones the compliance team already has.

4. **Find the enforcement option.** "Enforce verdicts" appears in the Inference hooks settings. In the settings view that Anthropic showed, it was on, and prompts went to the organization's endpoint first.

5. **Decide on failure handling.** Anthropic describes failure handling as configurable, so this is a choice the organization makes. Anthropic also states that requests are signed.

6. **Know where denials are recorded.** Each time a prompt is denied, the denial lands in the compliance Activity Feed, which is the place to look for prompts that received a deny verdict.